`content_block_start` fires as each block of a Claude API stream opens, and printing `event.content_block.type` at that point labels the output. With `display` set to `"summarized"`, a Python SDK program running `print(f"\n[{event.content_block.type}]")` shows `[thinking]` and the summary, then `[text]` and Claude's answer. If Claude skips thinking, the stream starts with text instead. The summary below is only an illustration:

```text
[thinking]
Compare both orders. Discount first gives $75.00, and coupon first gives $78.75. Add 8% tax to the lower one.
[text]
**Apply the 25% discount first, then the $15 coupon.** You'll pay **$81.00**. ...
```